**How do I get Claude Tag to respect our repo's conventions? We have a set file layout and every PR needs a particular label.**

Write them into a `CLAUDE.md` file at the repository root. That file is the place for conventions Claude should follow, including file layout, pull request labels, and dependencies to install. Claude picks it up after cloning the repository into a session started from Slack.

Your label requirement needs more than that, though. `CLAUDE.md` offers guidance and doesn't act as a gate, so it can't guarantee that a label is applied or a check passes. Anything a pull request must have should be set up as a repository rule.